m3-buyer is the component of the Infor Industry AI for Claude plugin that runs the operational buyer's work in Infor M3. It gives a morning view of what needs attention today, ranked by the orders that depend on it. Its scope also takes in purchase orders that are late, unconfirmed, blocked or not yet sent.